File expiration, a section of the page at `https://platform.claude.com/docs/en/build-with-claude/files.md`, is the reading to do before relying on Claude Files API expiry for data handling. The reason is that expiry is not a guaranteed-deletion control. In the Anthropic PHP SDK (0.43.0 or later, no beta header), expiry is set by passing `expiresInSeconds` to `$client->files->upload()`, and a message that references the file after it expires fails. That failure does not amount to a guarantee that the data has been deleted.